**Moving a shell tool to a later version without losing settings**

Tomasz inherited a log-cleanup agent from a colleague. Its command-line tool entry carries a few extra settings, and he worries that switching to the later version will force him to drop some of them.

In the beta Claude Messages API (`POST /v1/messages`), the two bash tool definitions, `bash_20241022` and `bash_20250124`, accept an identical set of five optional fields:

- `allowed_callers`, an array
- `cache_control`, which may also be null
- `defer_loading`, a boolean
- `input_examples`, an array of maps
- `strict`, a boolean

Any of these on the inherited entry remains a valid field after he edits `type`, and `name` stays `"bash"`. His updated JSON `tools` entry sets two of them:

```json
{
  "type": "bash_20250124",
  "name": "bash",
  "defer_loading": false,
  "strict": true
}
```

All five are optional, so he can leave out the ones he doesn't need.